**A package install that can't succeed mid-session**

A non-root user on a read-only root filesystem has no way to install packages, and that is the situation of an agent in a self-hosted Claude Managed Agents (beta) pod on Kubernetes. The agent works with what the image brought. For the published image, the named tools are the `ant` CLI, `jq`, `curl`, and `bash`, on an Alpine Linux base. Both restrictions come from how the `cma-sandboxes` Helm chart runs the image.